**Can I bake a `.netrc` into the runner image so Claude Code sessions can log in to our internal service through the Agent Proxy?**

Use a bundle credential instead. A session runs as the self-hosted runner's user, so any sign-in you don't want sent through the self-hosted Agent Proxy (public beta), a `.netrc` entry for example, belongs off the runner image. When sessions need a host's sign-in, store it as a credential in a Claude Tag bundle that applies to those sessions.

The same reasoning covers the runners' identities. Neither their cloud identity nor their Kubernetes service account may hold any of the rights that are ruled out for protecting the Agent Proxy VM and its disk.